What structured outputs do in the Claude API is constrain Claude's response to a JSON schema that you supply, so that a response which finishes normally is valid and can be parsed. They are not a separate tool. They enhance the Messages API itself, in its response format, its tool parameter validation, or both. The guarantee covers normal completion only: after a safety refusal (`stop_reason: "refusal"`) the output may not match the schema, and after `stop_reason: "max_tokens"` it may be incomplete.